**Q:** My unit test stops a Claude message batch from Go and then asserts that the status is `"canceled"`. The assertion fails every time. Did the cancel call not work?

**A:** The assertion expects the wrong string. In the Claude Go SDK, `client.Messages.Batches.Cancel` hands back two values, the batch and an error, and that batch's `ProcessingStatus` reads `"canceling"`. Check the error first, then compare against that value:

```go
canceled, err := client.Messages.Batches.Cancel(ctx, batch.ID, anthropic.MessageBatchCancelParams{})
if err != nil {
    log.Fatal(err)
}
fmt.Println(canceled.ProcessingStatus) // "canceling"
```

"Canceled" does appear elsewhere in the Message Batches API, which may be where the mix-up came from. When you read a batch's results, an individual request can come back as an `anthropic.MessageBatchCanceledResult`. That type describes one request's outcome and is separate from the batch's `ProcessingStatus`.